Chat and Cowork unified, the setting for the unified Claude experience, is on by default for new Claude Team organizations. For eligible existing ones, it turned on by default on December 1, 2026, a date that doesn't apply to organizations with zero data retention. If an owner had already turned it on, turned it off, or selected "Keep disabled", that choice stayed. Nothing turned on where Cloud code execution and file creation was off. Before the organization's deprecation date, though, enabling that setting starts the unified experience immediately, unless an owner has turned Chat and Cowork unified off.